**Under the /kb-article skill's suggested categories, the API reference would be filed under Features & How-tos, right?**

No, it goes under Integrations. The /kb-article skill in Anthropic's customer-support plugin (knowledge-work-plugins repository) suggests a knowledge base category tree in which Integrations holds one subcategory per integration plus the API reference. Features & How-tos holds one subcategory per feature area. Getting Started holds Account setup, First-time configuration and Quick start guides. Those three branches of the tree look like this:

```
Getting Started
├── Account setup
├── First-time configuration
└── Quick start guides

Features & How-tos
├── [Feature area 1]
├── [Feature area 2]
└── [Feature area 3]

Integrations
├── [Integration 1]
├── [Integration 2]
└── API reference
```

The bracketed entries are placeholders for your own feature areas and integrations.